At two in the morning, an on-call engineer sees builds backing up and has to choose between waking someone and waiting until the workday.

The escalation rules in the example runner-infra triage reference, fictional content in Anthropic's oncall-kit, separate two cases. If all CI runner classes are down, or queue age is blocking every merge, the incident is page-severity per `ONCALL.md`. If the cause is a provider stockout, meaning the cloud provider is out of a machine type, it gets a business-hours ping plus status communication. The stated reason is that "paging won't make machines exist." So she checks whether every class is down or every merge is blocked, and pages if so. For a stockout, she communicates the status and saves the ping for business hours.